Three things can be done with the threads of a beta Managed Agents session through the Anthropic TypeScript SDK: listing them, fetching one, and archiving one. Creating, updating and deleting a thread have no methods. Listing starts from the session's ID and gives `BetaManagedAgentsSessionThreadsPageCursor`, while fetching and archiving start from the thread's ID and both give `BetaManagedAgentsSessionThread`. These operations are `list`, `retrieve` and `archive` under `client.beta.sessions.threads`.

```
// GET /v1/sessions/{session_id}/threads
client.beta.sessions.threads.list(sessionID, { ...params })

// GET /v1/sessions/{session_id}/threads/{thread_id}
client.beta.sessions.threads.retrieve(threadID, { ...params })

// POST /v1/sessions/{session_id}/threads/{thread_id}/archive
client.beta.sessions.threads.archive(threadID, { ...params })
```